**Customers with only an access token when the workspace is archived early**

A customer without a refresh token, in Linked billing (beta on the Claude API), loses the token but keeps the link when the app's earlier default workspace is archived too soon. The default workspace is where requests with a customer's own access token run, and that token stops working within a few minutes of the archive. The customer remains linked. After a new default workspace is chosen, they only need to approve again: the same approval as the first time, with their existing user profile and no unlinking.